**I'm new to model review. I figured a hardcoded number in a formula was just a style nit, so audit-xls would file it as Info alongside things like color coding. Is that how it grades them?**

No, hardcodes rank a level higher. The audit-xls skill in Anthropic's anthropics/financial-services repository uses Warning for anything risky, and its examples are hardcodes, inconsistent formulas and edge-case failures. A hardcode looks like `=A1*1.05`, where the `1.05` should be a cell reference, and an inconsistent formula is one that breaks the pattern of its neighbors in a row or column. Info is reserved for style and best practice, such as color coding, layout or naming. Your color-coding example does belong under Info, but the hardcode belongs under Warning.